Some credentials saved in your organization's settings reach a Claude Tag self-hosted Agent Proxy as tokens. If your organization signed in to a service with OAuth as a bundle credential, the service's access token is what arrives. In another case, the proxy receives nothing but a derived token, valid for as long as the provider decides, while Anthropic keeps the material it was made from. That second case covers private keys and Google Cloud service account keys.